**`400`, `404` and `409` on Claude Tag settings writes**

These status codes can come back when writing settings through the Claude Tag API (beta, Claude Enterprise only):

| Code | Cause |
| --- | --- |
| `404` | The organization doesn't have the environment or pool |
| `400` | The environment is archived |
| `409` | Another change was made while the request ran |

The `409` is a conflict error that the API can return in that case. It usually means that no setting was stored.